`credentials.retrieve` is the Python SDK call for reading one credential in a Claude Tag Bundle, the container for credentials that Claude uses with outside services from Slack. The credential's `apc_` ID goes first as a positional argument, and the Bundle's `capp_` ID follows as the `bundle_id` keyword. It belongs to the Claude Tag API, which is in beta and available to Claude Enterprise organizations only.

```python
client = anthropic.Anthropic()

credential = client.beta.organization.claude_tag.bundles.credentials.retrieve(
    "apc_01SvpyRQK3nN6eH9uhRA7n1q",
    bundle_id="capp_011CZkZjLP1cWxj5EtMmdgbq",
)

print(credential.display_name)
```